**/ankra-new-cluster**

`/ankra-new-cluster` is a slash command in the Ankra plugin for Claude, the marketplace plugin for building, shipping and operating Kubernetes with Ankra. Running it stands up a new Ankra cluster. The command's description lists what the setup covers: provider, region, instance family, GitOps, ingress, DNS and TLS.

```
/ankra-new-cluster
```